**Q: Which beta header covers Claude Managed Agents, and is it still strictly one tool call at a time?**

The header is `managed-agents-2026-04-01`, and Claude Managed Agents is in beta. One call at a time is the wrong picture once async tools are in use. With async tools, the agent calls its tools from scripts, so a call that is waiting on you doesn't bring the session to a stop. Other work can run during that wait.

This matters most for approvals. If a call is parked until a person responds, the agent may still be doing other things, so a risky step needs its own protection. Set `always_ask` on the tool that performs the action, or check the approval in the code of yours that performs it.